A contributor who is uncertain about a requirement for the Claude Cookbooks is asked to open an issue for discussion first and submit the pull request (PR) afterward. Submissions that depart from the template's guidelines, or that come with too little detail, may be closed. The stated purpose of closing them is to keep the cookbooks high in quality and useful for the community. Both the warning and the advice appear in the closing note of `.github/pull_request_template.md` in anthropics/claude-cookbooks.